**Q: I'm reviewing a draft built with the initiating-coverage skill. Which charts should I expect under the investment summary and the financial performance parts?**

In the chart set defined by Task 4 (Chart Generation) of the initiating-coverage skill, part of Anthropic's anthropics/financial-services repository, the Investment Summary section has a single chart: chart_01, Stock Price Performance, covering 12-24 months.

The Financial Performance section has six:

- chart_02: Revenue Growth Trajectory
- chart_03: Revenue by Product
- chart_04: Revenue by Geography
- chart_10: Gross Margin Evolution
- chart_11: EBITDA Margin Progression
- chart_12: Free Cash Flow Trend

Two of those six are marked mandatory. They are chart_03, drawn as a stacked area chart, and chart_04, drawn as a stacked bar chart.